Sorted from cheapest upward by base input / output price per million tokens, the list begins with Claude Haiku 5.5 (from $0.10 / $0.50), continues with Claude Sonnet 5.6 ($2 / $10) and Claude Opus 5.6 ($4 / $20), and ends with Claude Fable 5.2 ($8 / $40). The gap between the last two is where the legacy Claude Opus 4.6 fits, at $5 / $25. A higher price buys no larger limits here, as each model has 1M tokens of context and 128K of synchronous Messages API output.